**Q: Our integration skips up-front thinking on Claude Sonnet 5.5. Someone proposed raising effort to `max` while keeping that setup. Will it work?**

It won't. Up-front thinking is switched off on Claude Sonnet 5.5 with this setting:

```text
thinking: {"type": "between_tools"}
```

The `xhigh` and `max` effort levels don't accept it, and a request that combines them returns a 400 error. The setting works at `high` effort or below, so at the top two levels up-front thinking can't be turned off.

Expect much longer thinking and much longer replies at `xhigh` and `max` too. Move to those levels only for work where you've measured a gain in quality.